A front-end engineer's checkout page fails silently, and she wants her agent to see the errors that the page's scripts have logged. The Claude Messages API browser tool `read_console`, with input type `BrowserReadConsoleInput`, returns console output: log entries, errors and warnings, one line per entry.

Two limits define what comes back. The output covers only what has accumulated since the driver attached to the tab, and only what has accumulated since the last read. A second read therefore shows new entries, and she keeps the earlier result if she needs it again.

Her first read returns nothing, which she does not take as proof of a clean page. The checkout tab was already open before the driver attached, and for a tab that predates the attach, an empty result does not mean there was no traffic. The optional `tab_id` picks the tab and defaults to the active one when omitted.